The Models API gives programs a way to ask about a Claude model's limits and capabilities. Limits are a model's bounds, and capabilities are what it supports. For Claude Sonnet 5.6 (`claude-sonnet-5-6`), a person can read published specifications such as the 1M-token context window and 128K-token maximum output, while software can query the Models API for model information on its own. The API reference, which explains how to make the query from code, is at https://platform.claude.com/docs/en/api/models/list.